**Moving to a free port or failing on a port conflict**

OAuth callbacks and CORS allowlists can tie a server to one exact port, so an error is the right outcome when that port is taken. Most dev servers have no such tie and can run on any free port. Claude Desktop's Code tab supports both outcomes through one boolean in `.claude/launch.json`, named `autoPort`. Setting it to `false` makes Claude fail with an error, while `true` has Claude locate a free port by itself, as in this example:

```json
"port": 3000,
"autoPort": true
```